To format code with Prettier, a contributor runs `bun run format`; to check whether formatting is in order, the command is `bun run format:check`. Type checking is handled by `bun run typecheck`, and the whole set of tests runs with `bun test`. These four commands are listed as the available scripts in the CONTRIBUTING.md of anthropics/claude-code-action, the GitHub repository for Claude Code Action.